**Q: Surely an HTML table, or a short text note, is fine for the financials when Claude builds a strip profile?**

Neither is allowed. The fsi-strip-profile skill, in the investment-banking plugin of Anthropic's anthropics/financial-services repository, instructs Claude: "Always use native PptxGenJS tables or charts - NEVER plain text prose or HTML tables." For tabular financial data, that means `slide.addTable()`. The skill marks two approaches as incorrect. One is a plain-text note such as `Note: FY2024 revenue growth +1.0%, Net Income $5.1B...`. The other is an HTML table that doesn't convert properly to PowerPoint. Revenue, margins, EPS and valuation figures in the company profile therefore appear as a native table or a native chart.